**Can I let Claude choose whether to call a tool, but stop it from calling several at once?**

Yes. In the beta Claude Messages API (`POST /v1/messages`), the `tool_choice` parameter controls how the model uses the tools you provide. Setting it to `{"type": "auto"}` leaves the decision to the model: it may call a tool or answer without one. That variant takes an optional boolean, `disable_parallel_tool_use`, which is `false` by default. Turn it on and the model outputs at most one tool use:

```json
{
  "tool_choice": {"type": "auto", "disable_parallel_tool_use": true}
}
```

"At most one" includes zero. Because `auto` still lets the model decide, a response with no tool use at all remains possible under this setting.